The general skill runbook of the Zoom plugin for Claude, in Anthropic's knowledge-work-plugins repository, carries a warning about naming: "SDK/API names can drift by version". It says to validate current names against the docs or raw-docs before release. The raw docs it lists in the repo are `raw-docs/developers.zoom.us/docs/` and `raw-docs/marketplacefront.zoom.us/sdk/`. The runbook also asks for documented fallback behavior for cases where API names or fields drift between versions.